Project coverage in Inference hooks file checks (beta, Claude Enterprise) takes in three kinds of saved content on claude.ai: documents that a member saves; documents that Claude Code or Cowork on a member's computer writes while signed in with the member's account; and files, such as a spreadsheet, that Claude saves from the environment where it runs code. Project documents that Claude writes in that environment aren't included. The new version of projects isn't checked, or isn't always checked, by the organization's AI security server.